**Changing instructions partway through a conversation in C#**

A mid-conversation system message lets an application give Claude a new instruction after a conversation has begun. In the Claude C# SDK it is a `SystemMessageParam` entry inside the `Messages` list. The top-level `System` parameter keeps the value it had on earlier requests.

Position matters. The entry goes directly after a user message, and it must either close the list or have an assistant turn after it. Code written against the SDK's beta path follows the same idea with a different type, `BetaSystemMessageParam`.

Before the new instruction is added, the history needs Claude's previous reply. A response becomes an assistant turn when each of its content blocks is wrapped in a `ContentBlockParam` built from the block's `Json`.

```csharp
using System;
using System.Collections.Generic;
using System.Linq;
using Anthropic;
using Anthropic.Models.Messages;

AnthropicClient client = new();

List<MessageParam> messages = [new UserMessageParam { Content = "Review process() in utils.py." }];
var first = await client.Messages.Create(new MessageCreateParams
{
    Model = "claude-opus-5-6", MaxTokens = 1024, System = "You are a code reviewer.", Messages = messages,
});

messages.Add(new AssistantMessageParam { Content = first.Content.Select(b => new ContentBlockParam(b.Json)).ToList() });
messages.Add(new UserMessageParam { Content = "Now review the calling code." });
messages.Add(new SystemMessageParam { Content = "From now on, include type annotations." });

var second = await client.Messages.Create(new MessageCreateParams
{
    Model = "claude-opus-5-6", MaxTokens = 1024, System = "You are a code reviewer.", Messages = messages,
});
Console.WriteLine(second.ID);
```

The second request carries four entries in the order user, assistant, user, system. The system entry follows a user message and ends the list, so the placement rule is met. Both calls pass the identical string `"You are a code reviewer."` as `System`.